A manager has set aside a full sprint to rewrite the response parsers of a résumé-feedback tool, expecting that moving from the first-party Claude API to AWS billing means a new payload format.

The parsers can stay. Claude Platform on AWS serves the Claude API itself (`/v1/{endpoint}`), so request and response shapes are unchanged from the first-party Claude API. The migration touches three things:

- **Base URL:** requests go to `aws-external-anthropic.{region}.api.aws`.
- **Authentication:** AWS credentials (SigV4) or an API key generated in the AWS Console.
- **Workspace header:** inference and resource requests carry `anthropic-workspace-id`, whose value is the `wrkspc_` ID of a workspace in the new organization.

Identical shapes don't mean identical features. Some platform features differ on Claude Platform on AWS, so the team should confirm that the ones the résumé tool uses are supported before moving it.